A freight company builds a dispatch assistant that looks up shipments by calling tools, using the Claude SDK's tool runner. The developer has configured a backup model for refusals. It works on one-off questions, yet the retry fails when a refusal lands partway through a tool session.

The backup is client-side fallback, a beta SDK middleware that resends a refused Messages API request to the next model in your list. Its retry fails on any request that continues a message thread. The tool runner uses message threads by default, so the dispatch assistant is exposed to this failure even though the developer never chose threads.

Anthropic's Client-side fallback reference gives the fix under "Message threads". The developer should apply it wherever the tool runner shares a client with the middleware, and also for any other request that continues a thread.